A team lead is reviewing a pull request for a dashboard widget that runs in Claude as an MCP App. The author added three outside hosts to an allowlist and noted, "These are only for fonts, so there's no risk." The lead wants to know whether that claim holds.

It does not. The list in question is `resourceDomains`, part of `_meta.ui.csp`, the content security policy allowlist on the app's UI resource. Every origin placed there is also added to the `script-src` and `style-src` directives. An origin allowlisted for its fonts is therefore allowed to serve executable code to the widget as well.

The lead asks that `resourceDomains` be limited to origins the team trusts with code. The entry needed for Claude's own font, Anthropic Sans, stays:

```ts
csp: { resourceDomains: ["https://assets.claude.ai"] }
```

For the other typefaces, bundling them into the widget is preferred over allowlisting public CDNs.